Keeping each use case on the best model was the purpose of running fresh evals (evaluations) whenever a new model was released. The same concern shaped how individual agent steps were assigned: latency, performance and cost were weighed, smaller models including Haiku took the simpler steps, and Claude Opus 4.5 and Sonnet took the complex missions. Anthropic's case study describes this routing by complexity as the approach Qonto used for the AI agents in its app.